**Q: A colleague says the debugging prompt example in Anthropic's guide "Scaling agentic coding across your organization" leaves out past fix attempts so that Claude Code starts fresh. True?**

No, the guide's content-rich prompt example does the opposite. It reports what changed recently: the sample login problem started after running `npm update` that morning. A "What I've tried" list then names five attempts: restarting the PostgreSQL service, verifying database credentials manually with `psql`, checking that the users table exists and has data, clearing the npm cache and reinstalling `node_modules`, and rolling back to a previous git commit, after which the issue persisted.

The prompt closes: "Please help identify the root cause and provide a fix that addresses both the database connection issue and any potential problems in the authentication flow."